**Claude for Education: Who Controls the Account**

Anthropic groups its products into two families. The consumer family includes Claude Free, Pro and Max. The commercial family includes Claude for Work, the Anthropic API and Claude for Education. A Claude for Education account therefore sits on the commercial side, and it is associated with a university's Claude for Education partnership.

That link to the university shapes how the account is run. The university's organization designates a Primary Owner, and the Primary Owner manages each user's Claude for Education account together with all of the data associated with it. A person who signs in and chats with Claude through this account is a user of it, while management of the account and its data rests with the Primary Owner.

The university also decides what the account can do. It determines which Claude services and features are accessible in Claude for Education, and it may choose to limit certain functionality. What one person can reach in Claude for Education depends on the choices that their own university has made.

The terms of use follow the same pattern. Use of a Claude for Education plan account is governed by the agreement between Anthropic and the university. A user who wants to know what that agreement says asks their Claude for Education administrator for the details.

**Review questions**

1. Is Claude for Education a consumer or a commercial product? It is commercial, like Claude for Work and the Anthropic API.
2. Who manages the account and its data? The Primary Owner designated by the university's organization does.
3. Who sets the available services and features? The university does.